Less setup for each customer is the result when a company building on Claude takes on the storage of safety data and the review of Safety Cases (risks found by automated safety monitoring) for its customers. In that arrangement the flagged inputs and outputs are accessible to the company's own team, and the party with zero data retention under Enterprise Frontier Safeguards (EFS ZDR) is the company. Anthropic labels this choice "You manage."